Every Claude plan, the Free plan included, gained Docs, Slides and Design when those three left beta. In that announcement, titled "Build live dashboards and animate explainers with Claude," Anthropic also put two products into beta: one for building live dashboards, named Claude Dashboards, and one for animating explainers, named Claude Motion.